**Comparing effort levels on Claude Platform**

"Comparing effort levels" is an example in Anthropic's Claude Platform material on thinking, Claude's reasoning feature. It shows a direct way to see how Claude's effort levels differ: send one prompt at every effort level, then compare the results. Two measurements are compared across the levels, the tokens used and the time taken. The prompt stays the same in each request, and the effort level is what changes.